**Decision guide: five questions for a team adopting Asana AI teammates**

AI teammates are Asana's AI agents. The answers below follow the recommendations in Anthropic's article "Agents you can coach: how Asana builds human-agent teams with Claude."

**Is the work structured yet?** If it is still an idea, a Slack conversation, or notes spread across docs, bring it to Claude and talk it through until the next steps are clear. Then log the actionable items as projects and tasks in Asana's Work Graph, its model of how work relates, so agents and colleagues can pick them up.

**Does the agent have a written role and scope?** If not, write its purpose, instructions, and the jobs it owns before creating it, the way one would for a new hire's first quarter. Settle which projects and documents it can read, which applications it can access, and which actions it can take.

**Who governs it?** Name users and admins as separate groups. Many people can work with an agent, while only a small, named group should control what it can access and how it behaves.

**Which team should own it?** Match editors to expertise. The team that owns the standard the agent applies, like brand voice or planning conventions, owns or administers the agent, and internal subject matter experts help build it.

**Should a piece of feedback last?** Anyone can give an agent feedback on a task, but only admins and editors can commit it to permanent memory, undo it, or delete from that memory. Feedback from other people applies to the current task alone. The article suggests building memory while working: ask the agent to remember decisions worth keeping, or to delete those no longer relevant or true.